**When one Terraform argument depends on its own beta header**

Occasionally a single argument on a Claude Platform resource needs a beta header beyond the ones its API always requires. The Anthropic Terraform provider's automatic handling covers only headers that every call to the beta API needs, so the extra one has to be requested in your configuration. This concerns resource types whose names contain `beta_`, for example `anthropic_beta_environment`. Where the type offers it, the place to list the header is the `betas` argument.